An installed and configured Git, plus a remote origin set up on the repository, form the baseline for using one git plugin from the Claude marketplace. Pull request creation adds an authenticated GitHub CLI (`gh`) to that list. These are the stated requirements of the Commit Commands plugin.